**Q: I assumed I'd need a "create workspace" call before adding Claude Tag to a channel in one of our Enterprise Grid workspaces. Where is it?**

You don't need one. If your organization owns the workspace only through its connection to a Slack Enterprise Grid (a company's group of workspaces) and the workspace isn't set up yet, go straight to Set Up Slack Channel with Slack's own workspace and channel IDs. The Claude Tag API, which is in beta for Claude Enterprise organizations, accepts that request even though listing the workspace's channels returns `404` beforehand. The same request sets up the workspace as a side effect, with no settings stored on it.